The team behind a shared whiteboard app argues about the moment a new user "gets it." The customer success lead thinks it is drawing a first shape; a developer thinks it is bringing in a colleague.

Anthropic's metrics-review skill, part of the product-management plugin in the knowledge-work-plugins repository, settles such debates with data. Activation is the percentage of new users who reach the moment where they first experience the product's core value. To find the activation event, compare retained users with churned users and ask what actions the retained group took that the churned group did not. The chosen event should be strongly predictive of long-term retention and achievable within the first session or first few days. The skill's examples are creating a first project, inviting a teammate, completing a first workflow and connecting an integration.